A reviewer checking a technology company's projections finds that share-based pay has been added to accumulated profits and wonders whether that is a slip. The formula reference of the 3-statement-model skill, in the model-builder agent plugin of Anthropic's anthropics/financial-services repository, includes that addition in its retained earnings schedule:

```
Beginning Retained Earnings
+ Net Income (from IS)
+ Stock-Based Compensation (SBC) (from IS)
- Dividends
= Ending Retained Earnings
```

Both net income and stock-based compensation (SBC) come from the income statement (IS). The same file's "Core Linkages" summary states a simpler form without SBC, where RE stands for retained earnings:

```
Retained Earnings:    Prior RE + Net Income - Dividends = Ending RE
```

The two versions differ only by the SBC line. With beginning retained earnings of 500, net income of 100, SBC of 30 and dividends of 20, the schedule gives 610 and the summary form gives 580.